The term "Developer API key" names the credential behind programmatic access to Claude. It is a secret, and code that holds it can call Claude through the Claude API. You generate the key in the Claude Console and then place its value in an environment variable called `ANTHROPIC_API_KEY`:

```bash
export ANTHROPIC_API_KEY="sk-ant-..."
```

Creating one requires a role that permits key creation. The Console steps cover the Claude API; access through a cloud platform uses that platform's own authentication.